Hundreds of vending machines report to one operator, whose C# restocking assistant gives Claude a tool for reading a machine's stock level. The developer would like that tool to be called from code that Claude runs, and plans to reuse a class from another service that produces files with Agent Skills.

The matching Claude API feature is programmatic tool calling. It needs no beta client in the C# SDK, since requests go through `client.Messages.*` with types from `Anthropic.Models.Messages`. Three types make it up:

- `CodeExecutionTool20260120`, the code execution tool class
- `ToolResultBlockParam`
- `ContentBlockParam`

The class that the developer meant to copy deserves a second look. Agent Skills are listed with `CodeExecutionTool20260521`, while programmatic tool calling is listed with `CodeExecutionTool20260120`. The two names differ only in their last digits, so the restocking assistant's request should be checked for the one ending in `20260120`.